`localhost:8080` fails as a Model Context Protocol (MCP) server name on Claude Opus 5.6 and Claude Sonnet 5.6, where the Claude Messages API's beta MCP connector treats the colon as an unsupported character and returns a 400 with code `mcp_server_name_invalid`. A short name of ASCII letters, digits, hyphens and underscores avoids the error:

```json
{
  "type": "url",
  "url": "https://example-server.modelcontextprotocol.io/sse",
  "name": "example-mcp"
}
```

For renaming a server in a running conversation, follow the Claude Opus 5.6 or Claude Sonnet 5.6 migration guide.